The alts-brief position table, defined in Anthropic's Claude for Financial Advisors plugin, keeps a fund on one row even when more than one source reports it, whether platform reads or an export the advisor hands over. Figures at different as-of dates each appear in the cell with their source and their own as-of date. A figure the sources agree on at the same as-of date is written once, with every source that gave it. The exception is a NAV (net asset value) that one source rounds and the other states in full: both are shown.